**A teammate's pull request added `run_tools_eagerly=True` to our Claude browser agent. What does that change?**

It enables early start in the Anthropic SDK's tool runner, the helper that runs the agentic loop for you. With early start, a call to your browser toolset driver can begin before Claude's response has ended. Anthropic's example for the browser toolset class (beta, Python and TypeScript SDKs) pairs the flag with streaming, so check that the pull request sets both:

```python
runner = client.beta.messages.tool_runner(
    model="claude-opus-5-6",
    max_tokens=1024,
    tools=[browser],
    messages=[{"role": "user", "content": "Open example.com"}],
    stream=True,
    run_tools_eagerly=True,
)
```

Here `browser` is your driver instance. A TypeScript project writes the same pair as `stream: true, runToolsEagerly: true` in the arguments to `client.beta.messages.toolRunner`.